**One bad upload, many later sessions**

An agent that processes an uploaded file could save some of that file's text to its memory store. On Claude Managed Agents (beta), sessions that come afterward read saved text as trusted memory, even though an outsider wrote it. The default attachment mode, `read_write`, leaves this path open. If the agent sees any untrusted input and has no real need to write memory, attach the store as `read_only`.